Two letters have already gone to a franchisee about the same breach, with no result. The franchisor's in-house lawyer is preparing a third and is tempted to reuse most of the second.

The demand-draft skill in the claude-for-legal litigation-legal plugin distinguishes echoing from repeating. Where a matter has prior correspondence, Claude is told to echo the key terms: the same characterization of the breach, the same framing of the core obligation and the same name for the transaction. It is told not to lift whole sentences. The skill's reason is that a letter reading like a copy-paste of the prior one signals that nothing has changed. The third letter should instead advance the posture with new facts, a new deadline or a new consequence.